Paxton Legal Research, Paxton's connector for U.S. legal research in Claude, carries a warning in its marketplace listing: "Legal research requires professional review." Paxton adds that search results and citation relationships do not establish that an authority is controlling, current, or sufficient for a legal proposition. An authority that turns up in a search therefore still needs professional review before anyone relies on it.